**Research preview and beta: two stages of a Claude feature**

Anthropic releases some Claude features before they become generally available. Such a feature carries one of two labels, "research preview" or "beta". Both labels signal that the feature is still evolving, but they are not interchangeable, because each describes a different stage of development.

Research preview is the earlier stage. A Claude feature with this label gives people a first look at something Anthropic is exploring. It is more likely to change significantly before it reaches general availability, so the version a person tries today may differ considerably from the version that eventually becomes generally available.

Beta is the later stage. A Claude feature marked beta is further along in development and is stable enough for regular use. Anthropic is still refining how it works, drawing on what it learns from the people who use it.

Neither label promises that a feature will stay. Some beta and research preview features graduate and become a permanent part of Claude. Others do not, and Anthropic sometimes removes features that don't work out. This holds for both labels, so the word "beta" describes how mature a Claude feature is now, while its long-term future remains open.